**Q: Which env vars can my `--on-work` script count on from the poller?**

Four of them. With self-hosted Claude Managed Agents (beta), `ant beta:worker poll --on-work <script>` calls your script for each claimed work item and supplies these:

- `ANTHROPIC_ENVIRONMENT_ID` is the environment whose queue the worker serves. You configure it on the worker host, and the poller passes it along.
- `ANTHROPIC_ENVIRONMENT_KEY` authenticates the worker to its queue, and it is passed along in the same way.
- `ANTHROPIC_SESSION_ID` is the session that the claimed work item represents. The poller sets it.
- `ANTHROPIC_WORK_ID` identifies the claimed work item. The poller sets this one too.

`ANTHROPIC_WORK_SECRET` is absent from that list because the poller does not set it.